Epic's access-to-care team is a group at the healthcare technology company behind MyChart that works with customers on operationalizing access to care, which means getting patients scheduled with the right specialist from the start. According to Seth Hain, Epic's SVP of R&D, the team built a shared Claude project to hold conversations about what was happening at each of its customers. Hain gave this example to Anthropic's Jonathan Dahlberg in a conversation at the event "The Briefing: Enterprise Agents."